**`auth.mcp_oauth` in `anthropic_beta_vault_credential`**

`auth.mcp_oauth` is a nested read-only attribute of the `anthropic_beta_vault_credential` data source, which reads a vault credential in the Anthropic Terraform provider (public beta). `mcp_server_url`, marked Sensitive, is the URL of the MCP server that the credential authenticates against. `expires_at` gives the time the credential's access token expires, in RFC 3339, and is absent if the expiry isn't known. `refresh` is the refresh token configuration, if the credential supports token refresh.

```
auth.mcp_oauth
  expires_at     (String)
  mcp_server_url (String, Sensitive)
  refresh        (Attributes)
```